**A number in the rebuilt entry signals a bug**

Any numeric value in an entry rebuilt for the beta Access Transparency transparency log (Claude Compliance API) is a mistake, because such entries, called leaves, contain no numbers. The integer `transparency_log_leaf_index` lies outside the version's field set and is dropped, as is `workspace_uuid`. Other errors to check for are unsorted keys, pretty-printing whitespace, more string escaping than necessary, and strings reformatted after the Activity Feed served them, whether timestamps or `reason_code`. Text that avoids all of these has the form known as canonical JSON.